Two teammates on a legal-deposition software team are stuck on the same morning. Daniel is locked out after repeatedly mistyping his password, and Yuki's new build cannot authenticate at all.

The general error table in the Zoom plugin's troubleshooting guide for the Zoom Windows Meeting SDK v6.7.2.26830 covers both cases. Code 1002 is a wrong user password, and the remedy is to check the password. Code 1019 means web login was locked after 6 failed attempts; Daniel has to contact support to reactivate it.

Yuki's problem could be either of two codes. With 3023, SDK authentication failed because the SDK key or secret is invalid, so she should check her credentials. With 3024, the account does not support using the SDK, and the step is to verify the license type.